Subtracting capital expenditures (CapEx) from cash flow from operations (CFO) yields free cash flow, which is read off the Cash Flow Statement tab of the Task 2 model and plotted as chart_12. The two profitability charts divide by revenue using the Income Statement tab instead: gross profit over revenue gives chart_10, and EBITDA (earnings before interest, taxes, depreciation and amortization) over revenue gives chart_11. All three calculations are specified in Task 4 of the initiating-coverage skill in Anthropic's `anthropics/financial-services` repository.